During a code review, Daniel, a tech lead at a language school, finds calls to Zoom's video library scattered through six screens of the school's iPhone app. He wants a clear rule to give the team about where that code belongs.

The iOS design guidance in the video-sdk skill of the partner-built Zoom plugin (GitHub repository anthropics/knowledge-work-plugins) supplies one: "Use a coordinator/store layer to isolate SDK-specific logic." The stated purpose is isolation, so that code specific to the Zoom Video SDK lives in one layer.

In the plugin's architecture, that layer is the Session Store / Coordinator. The SwiftUI or UIKit interface talks to it, and it calls the Zoom Video SDK for iOS, calls the Token API and receives the SDK's delegate callbacks. Following the guidance, Daniel's team would move the SDK calls out of the six screens and into that store.